**MCP tunnels on Claude Enterprise: how the connection is arranged**

An MCP (Model Context Protocol) server is something Claude can be connected to, and some organizations run such servers inside their own private network. MCP tunnels are the Claude Enterprise feature for reaching those servers. Anthropic announced in the Claude changelog that MCP tunnels had become generally available on Claude Enterprise, listing the product as Claude and the account type as Enterprise.

The defining property of a tunnel concerns the firewall. With MCP tunnels, an organization connects Claude to MCP servers inside its private network without opening inbound firewall ports. The diagram that accompanied Anthropic's announcement shows Claude beside a private network, with one tunnel linking out to several MCP servers.

Two groups of people in the organization take part, and their roles differ:

- **The infrastructure team** runs the tunnel software, and it runs that software inside the organization's own network.
- **Members** of the organization then use the private MCP servers as custom connectors.

The order matters in this arrangement. The tunnel software is running in the network first, and members' use of the servers as custom connectors follows from it. A member therefore works with a custom connector, while operating the tunnel software is the infrastructure team's job. Anthropic directs readers to the MCP tunnels docs to get started.